**Ordering one message when the user cuts into a pause**

Someone types "Also rename the branch" while the application is leaving Claude's pause unanswered. On the Claude Messages API, the application stops delaying and builds a single `user` message: the `tool_result` for the `wait` call, any late results from async tools, and finally the user's own words. If work is still running, the recommended `wait` answer ends with a space plus:

```text
If a message from the user follows that you have not answered and it needs a tool call, make that call now. Otherwise write your reply in a response with no call, even if you can only say that the work is still running. Do not call wait in that response.
```